**Q: Clients connect to my MCP server at `https://your-server.com/mcp`, and I put just `https://your-server.com` in the metadata's `resource` field. Close enough?**

A: No, use the exact URL that clients connect to. In Model Context Protocol (MCP) authorization over HTTP, the Protected Resource Metadata document tells clients which authorization servers your server trusts, and its `resource` field identifies your MCP server. RFC 9728 Section 3.3 says clients must not use a document whose `resource` doesn't match, so a client that follows the rule won't use yours.

Include the path:

```json
{
  "resource": "https://your-server.com/mcp",
  "authorization_servers": ["https://auth.your-server.com"],
  "scopes_supported": ["mcp:tools"]
}
```